**Labels, color and dates on a Claude API Workspace**

String pairs such as `"env": "prod"` and `"team": "platform"` appear together on a Workspace in an object named `tags`. A hex code like `"#6C5BB9"` is the value of `display_color`. Timestamps in the form `"2024-10-30T23:58:27.427722Z"` fill `created_at` and `archived_at`. These formats are shown in the example response of the Claude API's beta Get Workspace endpoint, called with `GET /v1/organizations/workspaces/{workspace_id}`.